**Worked example: counting certificate authorities on a Claude Enterprise MCP tunnel**

Suppose a single MCP tunnel in Claude Enterprise has to keep serving when one cluster or host stops. The fix is a second install, meaning another copy of the tunnel stack on a different cluster or host. Before adding it, count the certificate authorities (CAs) that the tunnel will hold. Two rules drive the count:

- A tunnel holds two CAs at most.
- Every install that uses a setup token adds a CA.

**Layout A: two Helm clusters, each with a setup token.** The first cluster adds one CA and the second adds another. The total is two, which is the maximum. Nothing is left over for a CA replacement.

**Layout B: two Helm clusters sharing your own CA.** Both clusters rely on the same CA, one that you supply, so the second cluster doesn't bring a separate one. This is the recommended practice for several clusters, because it keeps room for a CA replacement.

**Layout C: two Docker Compose hosts.** The first host is the one set up first, and it ran the setup component unless you use your own server certificate. The added host doesn't run setup. It uses the first host's server certificate and CA, so it adds nothing to the count.

Sharing has a consequence to plan for. When a CA is revoked, requests fail immediately on any install that still uses it, until an Owner adds it again or you replace it. In layouts B and C, retiring one install therefore means leaving the shared CA in place for the one that remains.

The CA limit is separate from the limit on tunnel clients. All installs together run at most three tunnel clients, one for each pod or host.